Halfway through restructuring a recipe app, Tomás rolls his Claude Code session back to an earlier point. A second later he realizes that he went too far: a useful explanation and two edited files have gone with it. His old habit would have been to ask for the same work again from memory.

Claude Code 2.1.361, released January 6, 2027, added an undo to the `/rewind` menu for this case. Right after a rewind, the undo can bring back both the messages and the files that were rewound. Tomás opens the menu again:

```
/rewind
```

He picks the undo there. Timing is the condition to remember: the option was described as working right after a rewind, so he should use it straight away instead of continuing with other work first.